**`file_id` in the Claude API's Download File endpoint**

`file_id` is the single path parameter of Download File, the Claude API endpoint `GET /v1/files/{file_id}/content`. Its type is string, and its value is the ID of the File whose content the caller wants. In the curl request below, the shell variable `$FILE_ID` fills that position in the URL.

```bash
curl https://api.anthropic.com/v1/files/$FILE_ID/content \
    -H 'anthropic-version: 2026-10-21' \
    -H "Authorization: Bearer $ANTHROPIC_API_KEY"
```